Claude Opus 5.5, Claude Opus 5, Claude Opus 4.8, Claude Sonnet 5.6, Claude Sonnet 5.5, Claude Sonnet 5 and Claude Haiku 5.5 support on-demand compaction on four offerings alike: Claude Models on Google Cloud (Anthropic managed), Claude Models on Google Cloud (Google managed), Microsoft Foundry (hosted on Anthropic) and Microsoft Foundry (hosted on Azure). On each one the feature is a Messages API beta, enabled by `compact-2026-09-04`, that has Claude summarize a conversation when the application sends the `compaction` parameter.